**Q: In the Claude Cookbooks recipe "Unblocking code review with the Claude Agent SDK", I assume one of the agents acts as the judge and rules on whether a bug is real and whether the fix worked. Correct?**

No, that decision belongs to code. The recipe splits the work among three agents. One finds bugs in the pull request, a fresh one proves each bug by way of a failing test, and a patcher fixes each bug that has been proven. None of them gives the verdict. In the words of the recipe's description, "Code, not an agent, decides every proof and every fix." The agents supply the suspected bugs, the tests and the patches, and the recipe's own code determines which proofs and which fixes stand.